# Ownership, registration and good faith in a DMCA notice

A DMCA takedown notice rests on the sender's rights in the work, so the takedown skill of the ip-legal plugin (in Anthropic's claude-for-legal repository) opens its send mode there. Step 1 asks four questions. What is the work's title or description? Does it have a US Copyright Office registration number and date? Is it owned outright, or held under an exclusive license with takedown authority? Has this use, or a broader use that might cover it, ever been licensed? The skill wants ownership and authority clearly on the record before any drafting, on the ground that they are the first things examined in cases under §512(f), the provision that exposes senders to liability.

Registration and authority matter in different ways. According to the skill, an unregistered work can still be the subject of a takedown. Registration is needed to file suit on a US work, and its pre-infringement timing controls statutory damages and fees. Authority is a harder limit, because a non-exclusive licensee typically cannot send takedowns on the licensor's work.

These answers return in Step 4. Section 512(c)(3)(A)(v) calls for "a statement that the complaining party has a good faith belief that use of the material in the manner complained of is not authorized by the copyright owner, its agent, or the law." The skill tests that belief with four checks: the sender has confirmed that the work is theirs or that an exclusive license gives takedown authority; has confirmed that no prior deal, implied license or Creative Commons grant covers the use; has considered fair use; and has reviewed the accused content directly, not just a report about it. Four yes answers make the belief colorable. A single no means a pause.